The top-level `web_search_count` in the List User Activity endpoint of the Claude Enterprise Analytics API used to undercount, because it did not count every search tool that Claude uses in chats. A fix announced on November 23, 2026 includes those searches, so the value can be higher. Most additions come from Chat and Cowork unified. Data for November 17, 2026 (UTC) and later gets the fix, so previously pulled counts for those days can change. Earlier days are not recounted.